**Why an older session ignores a change to its agent's workflows**

Suppose you disable dynamic workflows on a Claude Managed Agents agent, and a session you created earlier still has them enabled. This is expected in the beta: the earlier session holds its own copy of the setting, taken at creation, so later edits to the agent never reach it. The reverse also holds, and turning the feature on won't add it to an existing session. The copied value is the `workflows` setting of the agent's `multiagent_20261001` block, a type that Amazon Bedrock doesn't support.